**The `ExecStartPre` steps in `claude-runner.service`**

The example `claude-runner.service` unit, which runs a Claude Code self-hosted runner on Debian or Ubuntu (x86-64) behind the public beta Agent Proxy, has three `ExecStartPre` steps:

```ini
ExecStartPre=+/usr/sbin/nft list chain inet claude_runner runner
ExecStartPre=+/usr/bin/test -s /etc/claude/environment-secret
ExecStartPre=+/usr/bin/mkdir /var/lib/claude-runner-started
```

Place the secret before you start the unit, and start it only once, because a second start fails at `mkdir`. If the first start failed before any session ran, fix the cause, remove `/var/lib/claude-runner-started`, and start again. Otherwise, replace the VM.